Counting failed requests gave the author of a grant-writing assistant a frightening number and no idea where to begin. The assistant uses Claude Mythos 5.2 on the Claude API and rewrites its history in several places.

Preserved thinking invalidates every `thinking` block that follows an edit to the `system` prompt, `tools` or earlier messages, and a stale block fails again on each replay, so per-request counts overstate the damage. A baseline is measured per conversation, with three figures. Break share is the share of conversations with a break. The first-break turn distribution, reported as median and range, shows where reasoning starts being lost. Replayed-thinking coverage is how much of the test slice actually sent thinking back. The author then lists each cause with its `pattern`, its site in the code and whether it is deliberate, and ranks the causes by the turns of reasoning each one loses.